Claude for Excel and Claude for PowerPoint gained improved communication between the two add-ins, and at the time of Anthropic's announcement this was in beta. All Mac and Windows users on paid plans could access it. Skills in Excel and PowerPoint, which save workflows as one-click actions, were likewise available on all paid plans when Anthropic published "Advancing Claude for Excel and PowerPoint."